If each streamed piece of Claude's reply, such as "The" or "XenonLin", lands on its own line in the terminal, the cause is the automatic newline that Python's `print` appends. Text streamed from Amazon Bedrock's `converse_stream` looks more natural when the pieces run together as continuous prose. Suppressing that newline is done by passing `end=""`:

```python
chunk = event["contentBlockDelta"]["delta"]["text"]
print(chunk, end="")
```

Here `event` is a `contentBlockDelta` event taken from the `converse_stream` response's stream.